`permission_policy` is a per-tool setting in Claude Managed Agents (beta) with three values: `always_allow`, `always_ask`, and `auto`. Java and PHP name it `permissionPolicy`, and C# and Go name it `PermissionPolicy`. It takes the place of the Claude Agent SDK's `permission_mode` (TypeScript: `permissionMode`) and `can_use_tool` (TypeScript: `canUseTool`). When a call pauses for your approval, your client responds by sending a `user.tool_confirmation` event.